A podcast tool summarizes transcripts by calling Claude through Amazon Bedrock's `bedrock-mantle` endpoint. It also counts tokens before each request to decide whether to split a long episode. The developer wants Claude Opus 5.6 but isn't sure the current endpoint offers it.

The first step is to check the supported models for `bedrock-mantle`. If Claude Opus 5.6 isn't listed, the tool has to call `bedrock-runtime` instead. That endpoint serves the `InvokeModel` and `Converse` APIs, and its Claude Opus 5.6 ID is `global.anthropic.claude-opus-5-6`.

Before changing endpoints, the developer should check support for each feature that the tool uses. Token counting is one such feature, and because the episode-splitting logic depends on it, its support should be confirmed before any traffic moves.